A DevOps lead at a manufacturing firm that runs everything on Azure wants code changes scanned for security flaws, with model calls going through the company's Microsoft cloud. She needs the lines to put in the workflow.

The Claude Security plugin's GitHub Action can run on Microsoft Foundry. She adds `id-token: write` to `permissions`, then signs in with an `azure/login@v2` step that reads a Microsoft Entra application's IDs from two variables. The action receives `use_foundry: "true"`, the Foundry resource's name in `foundry_resource`, and the names of Claude Sonnet 5 and Claude Opus 4.8. Its other inputs are kept.

```yaml
      - uses: azure/login@v2
        if: github.event.pull_request.head.repo.full_name == github.repository || !github.event.pull_request
        with:
          client-id: ${{ vars.AZURE_CLIENT_ID }}
          tenant-id: ${{ vars.AZURE_TENANT_ID }}
          allow-no-subscriptions: true

      - id: claude-security
        uses: anthropics/claude-plugins-official/plugins/claude-security
        with:
          use_foundry: "true"
          foundry_resource: your-resource-name
          default_sonnet_model: claude-sonnet-5
          default_opus_model: claude-opus-4-8
```